**What an active gateway credential does to a saved claude.ai login**

A gateway credential variable or `apiKeyHelper`, once active in Claude Code, takes over authentication without erasing anything. If the developer previously signed in to claude.ai on that machine, Claude Code leaves the saved login in place. It simply doesn't send the login with the requests that carry the gateway credential, which is the credential a developer holds for the organization's LLM gateway.